Rendering a floor plan takes an architecture tool's backend about two minutes, and during that time the client notices nothing else the agent asks for. The render function is called directly inside the loop that reads events.

For a Claude Managed Agents session created with async tools (`async_tools={"type": "enabled"}`), the agent keeps working while calls run, so new events can arrive mid-render. Slow tools belong in the background, leaving the loop free to read the stream. In Python a thread does it, where `run` is the developer's function that executes the call and sends its result:

```python
import threading

threading.Thread(target=run, args=(call,)).start()
```

Calls can run at the same time, so whatever the tools share needs guarding. If two renders both update one project file, a `threading.Lock()` around that write keeps them from colliding.